**We let GKE auto-upgrade all our clusters. Fine to leave that alone for the one running Claude Managed Agents sandboxes?**

Not with the `cma-sandboxes` Helm chart for Claude Managed Agents (beta). Sandboxes can fail after an automatic upgrade to the next minor version, so Google Kubernetes Engine (GKE) clusters need a maintenance exclusion that blocks minor version upgrades.

The cluster must also run a supported version: GKE 1.35, or 1.36.3-gke.1767000 or a later 1.36 version.

An exclusion isn't permanent. It lasts at most until the end of support for the cluster's minor version. Before it ends, upgrade the cluster yourself with the "Upgrading a GKE cluster" steps in the install guide, found in the `anthropics/anthropic-cli` GitHub repository.